`MessageCreateParams::new`, `client.messages().create` and `.text()` are the three Anthropic Rust SDK calls that carry a question about an uploaded file to Claude and return the answer. The first builds a Messages API request, the second sends it, and the third gives Claude's reply text from the response.

```rust
let params = MessageCreateParams::new("claude-opus-5-6", [question], 16000);
println!("{}", client.messages().create(params).await?.text());
```

In this example the model is `claude-opus-5-6`, and `question` is a user message containing a block that refers to a Files API upload by its ID.